**MCP tunnel in Claude Enterprise: one tunnel, more than one location**

An MCP tunnel in Claude Enterprise isn't bound to a single machine. The same tunnel can run on several clusters or hosts, and each of them carries its own install of the tunnel stack. This layout serves two purposes. The first is availability, so that the tunnel keeps serving when one cluster or host stops. The second is migration, where you add an install in the new location and then remove the old install.